A review summary in an Enterprise Frontier Safeguards (EFS) S3 bucket for Claude does not automatically last as long as other review files. Its lifetime is the shorter of two Terraform settings, so with both defaults in place (28 days for transcripts, 2555 for `review_expiry_days`) it expires after 28 days. Transcripts expire on that 28-day schedule as well, and each expired transcript lingers as a noncurrent version for 3 further days. The number is a whole value between 1 and 28, changed only if Anthropic gives you another, and the setting that holds it is `transcripts_expiry_days`.